**Q: I'm joining logs from our lifecycle hooks with requests to our token-verifying service, and the session IDs never match. Hooks give `session_...`, the token gives `cse_...`. Different IDs?**

They refer to the same session with different prefixes. In a Claude Code self-hosted environment (public beta on Team and Enterprise plans), the session token's `ccr:session_id` claim is the session ID in `cse_...` form. It's the same value as the suffix of the `sub` claim, `ccr:session:<session_id>`, and the same string as `CLAUDE_CODE_REMOTE_SESSION_ID`.

Lifecycle hooks receive `CLAUDE_RUNNER_SESSION_ID` instead. To match the claim to that variable, replace the `cse_` prefix with `session_`. With a verified `payload` in Python:

```python
hook_session_id = "session_" + payload["ccr:session_id"].removeprefix("cse_")
```